**We never used Claude Haiku 4.5, so can I skip those migration steps and go straight from Claude Haiku 3.5 to Claude Haiku 5.5?**

The 4.5 steps still apply to you. Messages API code coming from Claude Haiku 3.5 or Claude Haiku 3 first makes every change that a Claude Haiku 4.5 migration needs. These include recounting tokens, selecting content blocks by `type`, removing `temperature`, `top_p`, and `top_k`, and replacing assistant prefill (a final assistant turn for the model to continue), which Claude Haiku 5.5 rejects with a 400 error. After that come six more areas: the model ID, the code execution tool version, the text editor tool version, stop reasons, trailing newlines in tool call string parameters, and prompts. Claude Managed Agents has separate steps for moving an agent to a new model.